Compaction at a token threshold is one of two kinds of compaction that the Claude SDK tool runner (beta) supports. Once the conversation reaches a token threshold, which you can set, the API summarizes it. The runner then includes that summary in its later requests automatically. As a result, a task can keep going beyond the context window.